`AwsCredentialIdentityProvider` is the interface that a custom credential provider follows when it supplies AWS credentials to the `AnthropicBedrock` client of the Anthropic SDK for AWS Bedrock (TypeScript and JavaScript). Such a provider is an async function returning an object with `accessKeyId`, `secretAccessKey` and `sessionToken`. Only `sessionToken` is marked optional; it is used with temporary credentials. The client receives the provider through its `providerChainResolver` option in non-Node environments.

```js
const customCredentialProvider = async () => {
  return {
    accessKeyId: 'your-aws-access-key-id',
    secretAccessKey: 'your-aws-secret-access-key',
    sessionToken: 'your-aws-session-token', // Optional, if using temporary credentials
  };
};
```